# Worked Example: From Traces to a Merge Verdict

Suppose a team audits a hypothetical system with a router and subagents A and B, following the audit step of Anthropic's single-agent-loop-kit skill, which moves multi-agent systems toward one agent loop.

The router comes first. It gets an inventory row with the verdict `main`, because it becomes the single loop. The kit observes that this prompt is usually the system's longest and holds the rules each team added. The code that picks an agent, passes context and stitches answers together is noted as glue, most of which goes away as subagents fold.

The team has a trace export with one line per subagent call, each giving a trace id, timestamp and agent name, so the skill's script can run:

```bash
python3 <skill folder>/scripts/coupling_map.py traces.jsonl
```

It reports volume, time share, common sequences and back-to-back pairs. The router is absent from this file, so `--exclude <name>` is left off.

Say A and B run together in most traces. That meets the condition for `merge:<other>`, which also applies when two subagents chain on each other's output or read the same data. Both rows get the verdict, each naming the other, and the pair is ranked by the busier of the two. The kit calls a merge cheap and fairly safe: the main agent lists one entry instead of two, and a handoff and its lost summary are removed. If both are thin, the plan can fold the pair in one change instead.

Should the code also show the link, confidence is `high`. With only one kind of evidence, or with no traces and chains worked out from code with traffic marked inferred, it is `medium`. A guess awaiting the owner's confirmation is `low`.